On a Monday morning, a production planner at a machinery company learns that a supplier's delivery of parts will be late. His worry is what sits downstream: which customers are waiting on goods that need those parts, and which other orders depend on them.

The Infor plugin, which connects Claude to Infor CloudSuites starting with Infor M3, is described on the Claude marketplace as handling this kind of question. According to its listing, Claude can trace in M3 how a purchasing or production issue affects customer orders and other dependent orders. A late delivery is a purchasing issue, so the planner could ask Claude to follow its effects through M3. The listing adds a second step after the tracing: taking corrective action in the system. It says this work stays within the user's own Infor permissions.